**Q: I'm on Claude Pro. Where does Anthropic keep its privacy answers for people like me, as opposed to everyone else?**

Go to the Anthropic Privacy Center at privacy.claude.com and open the collection called Consumers. It is written for people on the Claude Free, Pro and Max plans, so a Pro subscriber is in the right place, and so is anyone on Free or Max. The collection holds 28 articles, and its address is privacy.claude.com/en/collections/10663362-consumers. Titles you will find there include "How long do you store my data?", "Export your Claude data" and "Deleting Claude accounts".